# Briefing: The Comparable Companies Table in Task 3

**Subject.** Anthropic's financial-services GitHub repository contains an equity-research skill called initiating-coverage. Its Task 3 (Valuation Analysis) workflow fixes how peer data becomes a comparable companies table.

**Inputs.** Each peer contributes its current stock price, diluted share count, market capitalization, total debt and cash, and enterprise value (EV). It also contributes revenue, EBITDA, EBIT and net income for the Last Twelve Months (LTM), consensus estimates for the Next Twelve Months (NTM), a revenue growth rate and an EBITDA margin.

**Multiples.** Five ratios are computed per peer:

```
EV/Revenue (LTM) = Enterprise Value / LTM Revenue
EV/Revenue (NTM) = Enterprise Value / NTM Revenue (est.)
EV/EBITDA (LTM) = Enterprise Value / LTM EBITDA
EV/EBITDA (NTM) = Enterprise Value / NTM EBITDA (est.)
P/E (NTM) = Market Cap / NTM Net Income (est.)
```

**Layout.** The format is mandatory. Columns hold company, ticker, market cap in $B, the five multiples, revenue growth and EBITDA margin. Every peer has its own row, and the target company sits in a separate row. A closing note states the date of the market data, defines LTM and NTM, and names the sources.

**Statistics.** Beneath the company rows comes a statistical summary, which the workflow marks CRITICAL and calls mandatory. It reports the maximum, 75th percentile, median, 25th percentile and minimum of each column. In the workflow's illustrative table of seven placeholder peers, the EV/EBITDA NTM column shows 15.2x, 14.1x, 13.8x, 12.5x and 11.2x for those five statistics.